**A 400 error caused by the model identifier on Amazon Bedrock**

A 400 error comes back when a request to create a Claude Managed Agents agent on Amazon Bedrock identifies the model as `claude-sonnet-5-5`, because that is a Claude model name. The same error follows for `anthropic.claude-sonnet-5-5`, which lacks a geography prefix, and for the ARN of an inference profile. The fix is to put an inference profile ID in the `model` field of the beta `POST /anthropic/v1/agents` body:

```json
{"model": {"id": "us.anthropic.claude-sonnet-5-5"}}
```